A freelance data engineer named Tobias splits his week among three codebases: a reporting pipeline, an internal dashboard and a small open-source library. Looking back over recent months, he cannot say where most of his AI coding sessions went or what came out of them.

The impact report from Receipts, a plugin for Claude Code, answers three questions that match his uncertainty. First, it covers what he shipped. Second, it shows which projects that work went to. Third, it gives each project's share of his Claude Code usage. With those three parts, Tobias can see how his usage divides across the pipeline, the dashboard and the library, alongside the work delivered in each. The plugin gets these answers from his local session transcripts in ~/.claude/projects, cross-referenced against his local git history.